**Q: Once the tunnel client has connected, the token's job is done, right? I assumed a live MCP tunnel on Claude Enterprise keeps running whatever happens to the connect token afterward.**

A: No, the token still matters after the connection is up. The tunnel client, one part of the tunnel stack that you install, reads its connect token at startup, and a running client disconnects soon after that token expires. Revocation has a similar effect: when an Owner revokes a token, an install of the stack that uses it disconnects. So keep track of each token's expiry, switch your installs to a new token before the current one expires, and ask the Owner to hold off revoking the old token while any install depends on it.